**QuickDesign tagged my ads with labels like `high_potential` and `iteration_candidate`. What am I supposed to do with each?**

Those labels come from `quickdesign meta radar`, which grades Meta ad creatives and sorts them into four categories. The QuickDesign skill pairs each with a recommendation:

- `winner` has a high grade and meaningful spend, so scale its budget.
- `high_potential` has a high grade but low spend, so push more budget to test it.
- `iteration_candidate` has middling metrics, so iterate on the creative with a new hook or visual.
- `underperformer` has a low grade, so pause or kill it and reallocate.

Spend is what separates the first two categories, since both have high grades.